**Q: What kinds of incomplete content blocks exist in Claude's beta Messages API?**

There are five. `BetaIncompleteContentBlock` is a union type, meaning that a value of this type is one of several block types:

- `BetaIncompleteTextBlock`, whose `type` is `"incomplete_text"`
- `BetaIncompleteThinkingBlock`, whose `type` is `"incomplete_thinking"`
- `BetaIncompleteToolUseBlock`, whose `type` is `"incomplete_tool_use"`
- `BetaIncompleteServerToolUseBlock`
- `BetaIncompleteMCPToolUseBlock`

Three of the five concern tool calls: one for ordinary tool use, one for server tool use and one for MCP tool use. The other two cover text and thinking. Code that handles `BetaIncompleteContentBlock` exhaustively needs a branch for each of the five members.